A data-cleaning service shows customers a history of their agent runs with "Next" and "Back" buttons. The developer used the looping helper in a Claude client SDK, and "Next" was easy, but the helper offers no way to step back.

Auto-pagination in the Claude client SDKs moves forward only: it follows `next_page`, the cursor for the following page. Backward movement relies on the `prev_page` response field, the cursor for the previous page. Only `GET /v1/sessions`, part of the beta Sessions API for Claude Managed Agents, returns it. To wire up "Back", read `prev_page` from the current response and send it yourself as the `page` parameter:

```
GET /v1/sessions?page=<prev_page value>
```

On the first page `prev_page` is `null`, so the button can be disabled there. Other list endpoints do not return this field.